**Monday's scratch file is missing on Tuesday**

An agent saves notes to disk in one session, and a later session looks for them without success. In a Claude Managed Agents (beta) cloud environment this is expected, since filesystem state does not carry from one session to another: every session has a separate, isolated Linux container. Something that two sessions can hold in common is a memory store, which is shared by each session that attaches it.